One monitoring alert went off on Tuesday, yet Rafael found three automated investigations of it. His monitoring tool resends a webhook when it is unsure of delivery, and the webhook points at Claude Code's experimental routine fire endpoint, `POST https://api.anthropic.com/v1/claude_code/routines/{routine_id}/fire`. That endpoint starts a run of a routine, a saved prompt with repositories and connectors in Claude Code on the web.

The duplicates are expected behavior. An idempotency key is a value that lets a server recognize a repeated request and act only once, and this endpoint has none. Each successful request creates a new session, so a webhook caller that retries produces multiple sessions. Adding an alert ID as an extra body field does not help, because unknown fields are ignored. Rafael has to prevent repeats on his side, for example by recording which alerts have already received a `200 OK` and skipping those.